Priya manages the office of a three-person architecture studio. Before she suggests that Claude help with their books, email and calendar, she wants to know whether the studio's subscription covers it and whether everyone must install software.

The feature she is looking for is the Small Business plugin, a bundle of skills (task instructions) and the connectors those skills read from. It requires one of five Claude plans: Pro, Max, Ultra, Team or Enterprise. There are two places to add it. Priya can do so in Claude on the web, which works from a browser, or in the Claude desktop app. In either one, she starts from Customize in the left sidebar and then opens Plugins.